**I thought server-side compaction was all-or-nothing, with no hook for my code. Still true?**

There is a hook. Threshold compaction in the Claude Messages API (beta header `compact-2026-01-12`) normally summarizes older context and continues the response within the same request. Adding one boolean changes that:

```json
{"type": "compact_20260112", "pause_after_compaction": true}
```

With it set, the API pauses after generating the compaction summary and before carrying on with the response. Your application can use that moment to add content blocks. Typical additions are recent messages you want preserved, or instruction-oriented messages that Claude should see going forward. You won't get this behavior by accident: `pause_after_compaction` is `false` unless you set it to `true`.